**Showing text output in an html-plan plan**

Some planned behaviours produce only text: a command-line tool, a log, a generated file. The html-plan plugin has two ways to exhibit them. One is a `doc-code` block containing the output. The other is a `doc-mock` mockup with `frame="terminal"`, which draws a dark monospaced surface that should hold roughly 55 columns, meaning a `w` no greater than 480. Styling inside it uses `<b>` and the helper classes `.dim .g .r .y .b .m .o .inv .box`, as in this line of a terminal mock:

```html
<span class="g">✓</span> Scheduled for <b>Mon 8:00</b>
```